A product engineer on a fitness-coaching app checked her eval setup carefully before the first round: all columns filled, numbers believable. Five rounds later she only glances at the headline score and assumes the rest of the table is still fine.

The claude-api skill's eval hill-climbing workflow (`/claude-api hillclimb`, which improves a Claude app through repeated runs of a fixed eval) calls for repeating those pre-loop spot-checks on every new round's row. They apply to the status table, the per-round record kept at the top of `narrative.md`, and also to the Summary tab of `report.html` when the full viewer `build-report.mjs` is in use. Three conditions must hold for every metric and performance column: it is present, its value is plausible, and it is consistent with the change made that round. A row that fails points to a runner bug.